Suppose a background job in C# streams a request to the Claude API, displays nothing while the response arrives, and only wants the completed result. Writing an `await foreach` loop or joining deltas by hand is unnecessary for that job. The C# SDK can return the final `Message` directly from one awaited expression, which ends in `.Aggregate()`:

```csharp
Message finalMessage = await client.Messages.CreateStreaming(parameters).Aggregate();
```

The `parameters` value is the request's `MessageCreateParams`. The job should not also iterate that stream, since an extra pass would send a new request.